**Q: We ship Zoom meeting clients on web, mobile and desktop, plus a Linux build. I'm assuming Linux is the weak spot for breakout rooms and the rest are fully covered. Correct?**

Yes, according to the Breakout Rooms reference in the Zoom plugin for Claude, found in Anthropic's knowledge-work-plugins repository. It rates the Linux SDK as limited, with basic functionality only. Five other SDKs are rated as having full support for breakout rooms, the smaller groups a host can split a meeting into, though they expose it differently. The Web SDK has a complete API. The iOS and Android SDKs work through Creator and Admin helpers. On Windows and macOS, the SDKs provide a Controller interface.